Knowledge and vocabulary rich, sequenced and coherent, evidence-informed, flexible, diverse, and accessible: these are the six curriculum principles of Oak National Academy. Claude users can have the six applied through Oak's plugin, which is listed in the Claude marketplace on claude.com under the name Oak National Academy. Within that plugin, the component that applies them is `oak-curriculum-principles`.